Group by > Project was an option in the sidebar of the Claude tab in Claude Desktop. For third-party (3P) deployments it was removed as of version 19.9903.0 (2026-12-10), and the removal was announced with v19.28495.1 (2026-12-15). A person who wants to see one project's tasks together in that sidebar pins the project.